A parent volunteer assembling a school yearbook pasted Anthropic's Python vision example for the Messages API into a script, pointed it at a team photo, and got two full responses printed back to back. He assumes the first call prepares the picture for the second.

The calls are independent alternatives. Option 1 downloads the image and embeds it with a `base64` source. Option 2 hands over the image's address with a `url` source. Both go to `claude-opus-5-6` with the same picture and the same question, so real code should send only one. Keeping the `url` request leaves this, with no need for the `base64` and `httpx2` imports:

```python
import anthropic

message_from_url = anthropic.Anthropic().messages.create(
    model="claude-opus-5-6",
    max_tokens=1024,
    messages=[{
        "role": "user",
        "content": [
            {"type": "image", "source": {"type": "url", "url": "https://example.com/team.jpg"}},
            {"type": "text", "text": "What is in the above image?"},
        ],
    }],
)
print(message_from_url)
```